Wrong row: while tidying up in the Claude Console, the operator of an escape-room booking service cut the link to a regular customer's Claude account by mistake and is now hunting for a restore button.

There isn't one. In signing in with Claude, a beta feature of Claude Platform, that link is a sign-in connection, and unlinking it can't be undone. The only way back runs through the customer, who has to sign in again and approve offline access, the permission that lets the app keep its access.

That sign-in makes a new connection and doesn't revive the one that ended. The operator's practical step is to ask the customer to sign in once more with offline access, then store the refresh token from that sign-in.